An HR director at an insurer cannot fill open adjuster roles and asks whether faster software has anything to do with a shortage of people. Anthropic's customer story about DXC Technology connects the two: it treats the speed that Claude brings as added capacity. Its example is regulatory change, where embedding a new rule has historically taken the industry 12 to 18 months and, in DXC's use of Claude, work that took months now takes days. Bill Pieroni, DXC's Global AI, Strategy & Growth Executive, draws a conclusion for an industry facing a talent crisis. He argues that carriers "should be clamoring to increase capacity and competency of their workers." His argument names both how much work a carrier's people can handle and how skilled they are at it.